**What is Claude's legal summarization guide meant to achieve?**

*I'm pitching a legal-document tool to my director and need to state the purpose in a sentence or two.*

Anthropic's legal summarization use-case guide has you summarize legal documents with Claude for two aims. The first is to extract key information from the documents. The second is to expedite research.

For your pitch, that could read: "Claude summarizes our legal documents so that we can pull out the key information and speed up research." The guide is one of Anthropic's in-depth production guides for building common use cases with Claude, alongside ticket routing, customer support agents, content moderation and commerce agents.